`ResultType` values, which appear in the `resultType` field of a Model Context Protocol (MCP) result, are extensible in specification 2026-07-28. The core protocol defines `"complete"` and `"input_required"`, and extensions MAY add more. The supported set MUST be created from the core values and include any additional values of supported extensions that are advertised via capabilities. Any `resultType` value that the client does not recognize MUST be considered invalid.